`managed-agents-2026-04-01` is the beta header for Claude Managed Agents, and it covers session threads, the per-agent threads of a multiagent session. The feature has beta status on each of its four supported platforms: the Claude API, Amazon Bedrock, Claude Platform on AWS, and Claude Models on Google Cloud (Anthropic managed).